Migration from Claude Haiku 4.5 to Claude Haiku 5.5 includes three token-related tasks: recount the tokens in prompts, revisit `max_tokens` values, and redo cost estimates. The `max_tokens` parameter caps the tokens in a response. These checks are needed because Claude Haiku 5.5 uses a newer tokenizer, under which the same text counts as approximately 30 percent more tokens. Existing `max_tokens` values remain valid on Claude Haiku 5.5, although thinking tokens also count toward them.